**Mirroring a Claude Agent SDK query's transcript to a store**

By default the Claude Agent SDK writes session transcripts to JSONL files under `~/.claude/projects/` on the local filesystem. To have a query also mirror its transcript to a `SessionStore` object, such as an adapter for your own backend, pass that object in the query's options. The spelling depends on the language: Python uses `options=ClaudeAgentOptions(session_store=store)`, and TypeScript uses `options: { sessionStore: store }`.

```typescript
import { query, InMemorySessionStore } from "@anthropic-ai/claude-agent-sdk";

const store = new InMemorySessionStore(); // for development and testing

for await (const message of query({
  prompt: "Hello!",
  options: { sessionStore: store },
})) {
  if (message.type === "result" && message.subtype === "success") {
    console.log(message.result);
  }
}
```